**Separating `--safe-mode` sessions in hook telemetry**

When hook data from Claude Code mixes sessions launched with `--safe-mode` and sessions launched without it, one OpenTelemetry attribute tells them apart. Records from the first group carry `"true"` and the rest carry `"false"`. The marker is present on the `hook_registered`, `hook_execution_start`, and `hook_execution_complete` events, provided Claude Code is v2.1.169 or newer. Filter on the attribute named `safe_mode` to split the two groups.